**Which HTTP library to list after upgrading the Claude Python SDK to 1.x**

The project's own imports decide what its dependency file should name after a move to `anthropic` 1.x, Anthropic's Python SDK. Code that still calls other services through `httpx` keeps that requirement, while code that had `httpx` purely for the SDK can drop it. A module containing a line such as `import httpx2 as httpx` is a direct import of `httpx2`, the fork that the 1.x SDK uses for HTTP. That package deserves an explicit entry, even though installing `anthropic` already brings it along.